Working correctly alone is isolation behavior, and the effect that a newcomer has on other Skills is coexistence. Activating for the right queries while staying inactive for unrelated ones is triggering accuracy. Whether Claude accurately does what the Skill says is instruction following, and whether the results are correct and useful is output quality. An enterprise sets approval gates on these five dimensions before deploying any Agent Skill.